An architect at a design firm opens a new session and asks her administrator, Femi, why the model's ID starts with `global.` when the firm configured `us-west-2`. Femi deployed with a bearer token and never wrote down which models to offer.

That omission explains it. In Claude Desktop on 3P with Amazon Bedrock, when `inferenceModels` is unset, the model picker can offer every Claude inference profile that the account lists, including `global.` profiles, and a new session can start on one. AWS can process a request to a `global.` profile in any commercial AWS Region. Going without a list is possible only with a bearer token or a credential helper, since the other credential types require one.

If Femi wants `global.` profiles out of the picker, he sets `inferenceModels` to the IDs he does want, for example `us.anthropic.claude-sonnet-5`.